`tool_use_result.resourceLinks` appears on user messages that carry MCP (Model Context Protocol) tool results in the Claude Agent SDK for TypeScript. Version 0.3.257 added it. The field holds the `resource_link` blocks that the tool returned, so a host application can render the returned files without parsing the text of the result.

```ts
message.tool_use_result.resourceLinks
```

Here `message` stands for a user message carrying an MCP tool result.